After an update, a bakery chain's shift-swap agent makes its model calls with the operator's own key and endpoint. Nobody edited the server's settings, but the operator's shell profile exports credentials for other scripts.

Docker Compose hands certain variables from the terminal to the self-hosted Claude Managed Agents server, and the server uses their values for model calls. Before running any Compose command for the upgrade to 0.20.0, clear all three in that terminal:

```bash
unset ANTHROPIC_BASE_URL ANTHROPIC_API_KEY ANTHROPIC_AUTH_TOKEN
```

One variable works in the opposite direction and may need setting. If the stack runs under a custom project name, export that name as `COMPOSE_PROJECT_NAME` in the same terminal before continuing with the upgrade.